Seven fields stare back at the developer of a beekeeping journal app after he decodes the Google token from his App Engine service. He must tell Anthropic how to recognize this one service when it asks for Claude API access, and he is unsure which fields to use.

```json
{
  "iss": "https://accounts.google.com",
  "aud": "https://api.anthropic.com",
  "sub": "104892...",
  "azp": "104892...",
  "email": "inference-worker@my-project.iam.gserviceaccount.com",
  "email_verified": true,
  "exp": 1775527120
}
```

Workload Identity Federation (WIF) handles recognition with a federation rule, which should match two claims together. The `sub` claim is the Google service account's opaque numeric unique ID, and `email` is its human-readable address. Google never reuses the unique ID, so pinning `sub` protects the rule if the account is deleted and a new one is created with the same email. The other claims present are `iss`, `aud`, `azp`, `email_verified` and `exp`. Requesting the token with `format=full` makes it carry `email`.